**Full list of message thread error codes with HTTP statuses, please.**

Message threads (the beta `thread` field on `POST /v1/messages`, header `message-threads-2026-08-12`) have five codes, found in `error.details.error_code`:

| Status | `error_code` |
| --- | --- |
| 404 | `thread_not_found` |
| 400 | `thread_fingerprint_mismatch` |
| 400 | `thread_already_continued` |
| 400 | `thread_continue_in_flight` |
| 400 | `thread_unsupported_request` |

Only `thread_not_found` is a 404. The other four share status 400, so read the code as well as the status. All five are returned before the model runs, which means that the failed request uses no tokens and the thread stays exactly as it was. Some thread 400s have no `error_code` at all, such as a continue request without `previous_message_id`.